Yuki builds dashboards for a fleet of Claude Code self-hosted runners. Her queue-time chart lumps returning sessions together with brand-new ones, and she has no count of sessions that never got a runner.

Claude Code 2.1.328 added two orchestrator metrics that answer her. The first appears on the orchestrator's `/metrics` and separates the wait of a re-opened session from the wait of a new one:

```
claude_code_self_hosted_orchestrator_session_queue_wait_by_reason_seconds
```

The second tallies, broken down by cause, how many times Anthropic gave up on starting a runner for a session:

```
claude_code_self_hosted_orchestrator_sessions_given_up_total
```

Yuki charts the first to split her queue times and the second to see why sessions were abandoned.